**Q: I'm new to Claude for Teachers. When the lesson differentiation skill hands me my materials, what is the message supposed to include at the end?**

Anthropic's k12-lesson-differentiation skill requires the chat message that delivers the documents to end with three things, in this order:

1. A learner-variability statement about specific learner needs, on the first output turn when Claude never asked about them.
2. Lesson-specific next steps, offered on the first output turn.
3. A satisfaction ask, checking whether you are happy with all four documents or want changes, on every output turn.

Each item must appear in the chat message itself. Stating one only inside the printed teacher plan does not count as meeting the requirement.